`extension_inbound_block_rule` is the resource in Zoom Phone's granular OAuth scopes for adding (`write`) and deleting (`delete`) an extension's inbound block rule, and `list_extension_inbound_block_rules` is the resource for listing (`read`) those rules. The granular scopes reference of the partner-built Zoom plugin in anthropics/knowledge-work-plugins gives these scopes three forms: with no suffix, with `:admin` and with `:master`. Account-level block rule scopes, by contrast, have only the two suffixed forms. The add endpoint shows the pattern:

```
phone:write:extension_inbound_block_rule
phone:write:extension_inbound_block_rule:admin
phone:write:extension_inbound_block_rule:master
```